**"No delete event, so it must be alive"**

A cruise line's developer tracks Claude projects per ship. When a project lookup returns 404, her script searches the event history, and if it finds no deletion it labels the project active and retries.

The first half is right. The Claude Compliance API's Activity Feed keeps exposing a project's lifecycle events after the project itself is gone, so recent `claude_project_created` and `claude_project_deleted` activities are what to reconcile a project 404 against.

The conclusion is wrong. When the organization's retention policy deletes a project, the feed records no `claude_project_deleted` activity. A project with a creation event and no deletion event may therefore be gone. It may also still exist, since the API doesn't return every project in the new projects experience. The script can label a project deleted when the activity is present, and should leave it as unknown when the activity is absent.